Years ago, Yuki configured her team's repository to leave test folders out of downloaded archives and to store design assets with Git LFS. Now her plugin can't get past the Claude plugin directory's validation, which shows **Couldn’t validate that repository** and no findings.

The cause is in her `.gitattributes` files, which the developer portal checks under two rules. The attributes `export-ignore` and `export-subst` must be absent from every `.gitattributes` file in the repository. The `filter` attribute, Git LFS included, and other attributes that rewrite file contents must be absent from `.gitattributes` files at the repository root, above the plugin folder, and inside it. The plugin folder is the one containing `.claude-plugin/plugin.json`.

Yuki removes `export-ignore` everywhere, takes the Git LFS `filter` lines out of those three locations, pushes, and validates again.